Claude Code's Grep tool offers three output modes. `files_with_matches`, the default, returns file paths only, with no line content. `content` returns matching lines with file and line number. `count` returns the number of matching lines per file, followed by a total across all matching files; for a `multiline` pattern that can match a line break, it counts matches. In `content` mode, an `offset` pointing past the last match of a pattern that has matches returns `No entries at this offset`, so Claude widens or resets the offset.